**yolo-export (Ultralytics YOLO plugin)**

`yolo-export` is a skill in the Ultralytics YOLO plugin for Claude, meant for exporting or deploying Ultralytics YOLO models in Ultralytics Platform or in code. It covers the Platform Export tab, the CLI command and the Python method:

```
yolo export
```

```python
model.export()
```

The formats its description lists include ONNX, TensorRT, CoreML, Core AI, OpenVINO, LiteRT and NCNN.